Windows users of Claude Desktop on 3P normally see a system account picker during brokered sign-in to the local Microsoft 365 connector. An administrator who wants the sign-in to take the work account already signed in to Windows, with no picker, sets the `microsoftAuthDefaultAccount` configuration key to `enabled`. The picker is not removed in every situation: certain requirements apply to the key, and some cases still show it.